**Q: We picked Claude Fable 5.2 for hard problems, so shouldn't we just run everything at `max` effort?**

Begin at `high`, the API default. Claude Fable 5.2 and Claude Mythos 5.2, built for demanding reasoning and long-horizon agentic work, always have adaptive thinking on, so effort is your main lever on thinking depth, latency and cost. Most of the capability gain has already arrived by `high`; above it, improvements are uneven and depend on the task. Move to `xhigh` for your hardest long-running coding and agentic jobs once you have measured a benefit, and drop to `medium` or `low` where evals show quality holding. `max` is slower and pricier than `xhigh`, often for little gain. Keep it for measuring the model's ceiling or the rare task where time and tokens don't matter.